Getting the Claude Agent SDK hosting cookbook's Kubernetes gateway reachable at `localhost:8080` involves building three images, loading them into a local kind cluster, applying all the manifests and setting up a port-forward. Callers also need bearer tokens, which are generated for the demo tenants `alice` and `bob` and printed last, ready for the caller to export whichever one it will use:

```bash
export ALICE_TOKEN=...   # printed by kind-quickstart.sh
export BOB_TOKEN=...
```

One script handles all of these steps. With `ANTHROPIC_API_KEY` exported, it is launched from `hosting/kubernetes` as `./kind-quickstart.sh`.